The Claude Code VS Code extension puts Claude Code inside the VS Code editor. It supplies inline diffs, an integrated terminal and file context, and it runs on the same underlying engine as every other Claude Code surface. Third-party providers work in this extension. Scripting and the Agent SDK are not part of it, since both are limited to the Claude Code CLI.